Figma Make is Figma's Claude-powered product for creating interactive prototypes or apps from descriptions or existing Figma designs. According to Anthropic's case study on Figma, it is blurring the boundaries between different roles, helping everyone visualize an idea, participate in the design process, and bring a product to life. The case study describes this as a shift that goes deeper than tools and is changing how teams approach product development: "Now, engineers can design, product managers can prototype, and designers can ship software."